A code-review agent ran smoothly for a dozen turns, then failed with a 400 error the moment the developer restarted it under new instructions. The error code was `thread_unsupported_request`, and the message reported too many blocks with `cache_control`, the marker for a prompt caching breakpoint.

The agent uses the SDK helper for message threads, a Claude API beta (header `message-threads-2026-08-12`), and had placed a breakpoint on each diff it submitted. The restart built a new thread from `thread.params`, the helper's fields plus the full conversation. A thread started that way sends each message exactly as it was originally given, old breakpoints and all, and a request allows no more than 4.

The fix is to strip `cache_control` from older messages in the params until at most 4 remain in the request. Replays and a fork's first turn differ: there the helper omits earlier turns' breakpoints itself.